Fatima's catalog script passes supplier web links to Claude so that it can read product photos and spec sheets. One product fails every time, and her loop keeps sending the identical request five more times without success.

The response from the Claude API's Messages API (`POST /v1/messages`) is HTTP 400 with `media_download_failed` in `error.details.error_code`. One or more images or documents could not be downloaded from their URLs, and trying again is not expected to help. Her retry loop should therefore stop on this code.

The error's `paths` lists the blocks whose downloads failed. For each of them, Fatima can fix the URL, send the content another way, or remove the block. A retry makes sense only after she has made one of those changes.